**Briefing: sites that moved, failed or blocked the state Medicaid policy scrape**

*Background.* `state-policy/STATES.md`, part of the fraud-detection skill in anthropics/healthcare, tracks a scrape of state Medicaid policy documents. A loop picks the first row marked `[ ]`, discovers the index URL, scrapes policy-PDF links in Chrome, writes `<state>.json` and flips the row to `[x]`. Every row lists the index URL, a count of PDFs and access notes. All rows from South Carolina through the District of Columbia show `[x]`, including those where the site caused trouble.

*Addresses that changed.* Alaska's manuals.medicaidalaska.com returned NXDOMAIN, meaning that the name did not exist in DNS, and the content had moved to the DHSS extranet. West Virginia's old dhhr.wv.gov/bms paths were dead, and the policy manuals are at bms.wv.gov. Nevada's dhcfp.nv.gov issues a 301 redirect to nevadamedicaid.nv.gov.

*A lookup failure at crawl time.* For the District of Columbia, dc-medicaid.com gave a DNS SERVFAIL during the crawl. The row is marked browser-only, and its document IDs were taken from cache. The checklist describes DHCF policy as about 15 per-type MMIS billing manuals together with DCMR Title 29 rulemakings on dhcf.dc.gov. It also notes that non-emergency medical transportation is brokered (MTM) and that there is no standalone Lab manual.

*A gated portal.* Kansas is browser-only for a different reason. The whole KMAP site is OAM-gated, and curl is sent by a 302 redirect to `obrar.cgi`. The 50 per-service fee-for-service manuals on the portal are reached through a Kendo dropdown.